An organization owner in Claude for Government who once set a Config value and now wants to inherit from above again can drop that value. Doing so returns the setting to what the level above supplies, which may be a tenant value and not the Anthropic default, and it leaves every other level's value in place. The steps are to expand the setting on the Config page, choose **Reset to default**, and save.